Session creation through `client.beta.sessions.create` is the point at which a GitHub repository gets mounted in Claude Managed Agents (beta). The call names the agent by ID, the environment (a reusable container configuration) by `environment_id`, the vault for GitHub MCP auth by `vault_ids`, and the repo in `resources`. The agent object itself carries no repository. In TypeScript:

```ts
const session = await client.beta.sessions.create({
  agent: agent.id,
  environment_id: envId,
  vault_ids: [vaultId],
  resources: [
    {
      type: 'github_repository',
      url: 'https://github.com/owner/repo',
      authorization_token: process.env.GITHUB_TOKEN,
      checkout: { type: 'branch', name: 'main' },
    },
  ],
});
```